Reading the Claude Desktop configuration through the Admin API requires a key with the `read:desktop_config` scope, and replacing it requires `write:desktop_config`. The key must also be an organization-level key. A request to `https://api.anthropic.com/v1/organizations/desktop_config` that fails either requirement is answered with `403`. For example, a pipeline whose key holds only `read:desktop_config` can fetch the document, but its POST to replace the configuration returns `403`.